`sessions.archive` authorizes two routes on Claude Models on Google Cloud (Anthropic managed). The first, `POST /v1/sessions/{session_id}/archive`, archives a session. The second, `POST /v1/sessions/{session_id}/threads/{thread_id}/archive`, archives a thread within a session. Among the predefined Google Cloud IAM roles, `roles/claude.admin` and `roles/claude.user` hold this permission, and `roles/claude.viewer` does not hold it.